**Q: Why would the claude-for-legal litigation setup want details on our outside law firms?**

It needs them for a later skill. In the litigation-legal plugin of Anthropic's claude-for-legal repository, the `/cold-start-interview` skill has an in-house Landscape pillar that tells Claude to record your outside counsel bench: the firms, lead partners, matter type, rate posture and engagement letter status. Claude is also told to ask for your outside counsel guidelines as a seed document, meaning an existing document of yours that it can read and learn from. This information feeds the `/oc-status` skill, which later drafts weekly status requests to those firms.